Every subscription in Ingrid's CI notifier dies after the same short interval. The cause is her client library, which gives up on any request that has not finished in time.

For push delivery in the MCP Events extension (SEP-3415, created 2026-10-05), clients SHOULD NOT apply their default request timeout to `events/stream`. The heartbeat, a periodic keepalive notification, is the liveness signal. A client that receives no message on the stream for three times the granted `heartbeatMs`, counted from `notifications/events/active`, SHOULD treat the stream as dead and reconnect with its cursor. With a grant of 15000 ms, that limit is 45 seconds.

Local servers behave differently. On stdio the client spots a dead server by end of file on stdout, so the heartbeat serves only to advance the cursor, and the server MAY grant a longer interval there.